**Building two small helpers for Claude Tag domain entries in Python**

Teams that edit domain entries often (the allow and block rules for hosts inside a Claude Tag Bundle) can wrap the two write calls below. Both belong to the Claude Tag API, which is in beta for Claude Enterprise organizations, and both need an Enterprise Admin API key with `write:claude_tag`. Neither works on read-only entries.

```python
import anthropic

client = anthropic.Anthropic()
domains = client.beta.organization.claude_tag.bundles.domains


def set_methods(entry_id, bundle_id, methods):
    domain = domains.update(
        entry_id, bundle_id=bundle_id, match={"methods": methods}
    )
    return domain.match.methods


def remove_entry(entry_id, bundle_id):
    deleted = domains.delete(entry_id, bundle_id=bundle_id)
    return deleted.bundle_domain_id


print(set_methods(
    "apr_01Tk7mWb4XcQ9dF2yLs8Vn3e",
    "capp_011CZkZjLP1cWxj5EtMmdgbq",
    ["GET", "HEAD", "OPTIONS", "POST"],
))
```

**Why the name is `set_methods`.** Calling it `add_method` would mislead callers. The API swaps the stored list for the list it receives, so a method missing from the argument disappears from the entry. The sample call gives an allow entry `POST` by naming all four methods, and the hosts stay put because `match` doesn't mention them.

**What `set_methods` doesn't cover.** It is no tool for converting an allow entry to a block entry or back. That conversion needs more fields in the update request.

**What `remove_entry` returns.** A successful deletion answers with `type` equal to `bundle_domain_deleted` and `bundle_domain_id` holding the `apr_` ID of the removed entry. The helper passes that ID back so that callers can log it.

**A warning for the docstring.** Removing an entry of either kind can give Claude wider network access, because the environment (Claude's sandbox) might allow requests that the entry stopped.